Tome evaluated Claude against other models for its sales use case, and Head of AI Ves Stoyanov singled out one advantage above the rest. "Most importantly, the quality of the sales strategies Claude generated was higher— they were more coherent and actionable," he said. He concluded that "for helping reps strategize how to approach target accounts, Claude was the winner." Anthropic's case study reports this as Tome's finding and does not specify which Claude model version was tested.